**Which header is mandatory when registering External Storage**

Of the two Anthropic headers on a request that registers a cloud bucket with the Claude API, one may be left out and one may not. A request can omit `anthropic-version`. It can't omit the beta opt-in, because Create External Storage (`POST /v1/organizations/external_storage`) is a beta endpoint. The header for that opt-in is `anthropic-beta`, and the value it must include is `efs-2026-10-01`:

```bash
-H 'anthropic-beta: efs-2026-10-01'
```